**Exempting a tool from clearing in Java, PHP, C# or Go**

When tool result clearing, part of context editing (beta) on the Claude API, removes output that Claude still needed, the tool that produced it can be put on an exemption list. From then on its results are never cleared. The cost is space, because they continue to take up context. The list has a language-specific spelling: a Java or PHP developer writes `excludeTools`, and a C# or Go developer writes `ExcludeTools`. All of these refer to the `exclude_tools` configuration option of `clear_tool_uses_20250919`.